An on-call developer is paged about a payment service that he has never touched. He needs to know which team owns it, what it depends on, and whether it was in good shape before tonight. His company tracks these things in Port, but he would rather ask in plain words than hunt through screens.

Port IO, the Claude marketplace plugin that connects Port's context lake and software catalog to Claude, addresses this kind of question. According to its listing, users can query services, dependencies and ownership using natural language, so he can type a question such as "Who owns the payment service, and what does it depend on?" The listing also says that users can analyze scorecards and service health, which covers his third question. The plugin's tools include `list_entities` and `list_scorecards`.